**What a `session.status_idled` handler must check**

`session.status_idled` fires in two situations in Claude Managed Agents: the agent is done, or it is waiting on a tool result. The webhook handler tells them apart by listing the session's events and looking for an `agent.custom_tool_use` event, such as a call to a custom tool named `escalate`, that has no result yet. Any such call is queued for review; with none, the run is finalized. In this Python code, `has_result`, `enqueue_for_review` and `finalize_run` are functions your server supplies.

```python
events = client.beta.sessions.events.list(session_id=session_id)
pending = [
    e for e in events.data
    if e.type == "agent.custom_tool_use" and e.name == "escalate"
    and not has_result(events, e.id)
]
if pending:
    for tu in pending:
        enqueue_for_review(session_id, tu.id, tu.input)
else:
    finalize_run(session_id)
```